Remote Control and a cloud session can both fail to fit a Claude Code task. Remote Control needs your machine to stay on, and a cloud session can't reach what is only on that machine, so a task with both constraints fits neither yet. If the missing piece is code or configuration, push it to the repo and use a cloud session. If it's a database on your laptop or an interactive sign-in, find a way to leave the computer on. For work under way in a terminal on a computer that has to close, push what's done, start a new cloud session, and describe what's left.